**Q: I deployed Claude for Outlook from the store through Integrated apps, and people still don't see it. How long should I wait, and what's plan B?**

Give it 72 hours. If Claude for Outlook still has not shown up for people by then, deploy it from the manifest file instead. Download the manifest from https://pivot.claude.ai/manifest-outlook.xml, go to Settings, then Integrated apps in the Microsoft 365 Admin Center, select Upload custom apps, then Office Add-in, and upload the file. Assign people, select Finish deployment, and grant Microsoft Graph admin consent. That route can also take up to 72 hours to reach everyone, and people may need to restart Outlook.